**Mythos Preview with adaptive thinking: Anthropic direct or Google Cloud?**

*We have access to both the Claude API and Claude Models on Google Cloud (Anthropic managed). Which one covers Mythos Preview, and do the lists otherwise match?*

Use the Claude API for that model. Claude Mythos Preview is listed for adaptive thinking (Claude choosing per request how much to reason) on the Claude API but not on Google Cloud (Anthropic managed). Apart from that, both platforms support the same set:

- Claude Fable 5.2, 5.1 and 5
- Claude Mythos 5.2, 5.1 and 5
- Claude Opus 5.6, 5.5, 5, 4.8, 4.7 and 4.6
- Claude Sonnet 5.6, 5.5, 5 and 4.6
- Claude Haiku 5.5

On each platform, the list applies to the Messages API and to Managed Agents.